Par rates, zero rates, discount factors and forward rates for a government yield curve all come from one tool in the LSEG Financial Analytics Plugin. Getting them takes two steps, since the caller begins by listing which curves are available and only then asks for curve points to be calculated. LSEG's LFA MCP Server exposes this two-phase tool under the name `interest_rate_curve`.